**Getting setup and debugging help for the Chat SDK quickstart**

A developer who is setting up the research analyst in `managed-agents/chat-sdk`, or who hits a problem while running it, has one document to turn to. This quickstart from the anthropics/claude-quickstarts repository, which pairs Vercel's Chat SDK with Claude Managed Agents, collects its walkthrough of the setup, its gotchas and its debugging guidance together. That file is `skill.md`, and it also shares the project's design notes with `CLAUDE.md`.